Signing in to Claude Code with `/login` makes the availability of MCP skills depend on the plan. On Pro, Max, or Ultra, MCP skills (skills that MCP servers provide alongside their tools) are on. On Team or Enterprise, they are off until the organization turns them on. On January 21, 2027, MCP skills turn on by default for Team and Enterprise plans. The default stays off for organizations with a compliance setting such as HIPAA, zero data retention, or customer-managed encryption keys.